**Shrink ignores a grant's age**

Shrink, in the openshell-policy reference of anthropics/claude-quickstarts, produces a diff of `policy.yaml` that removes network grants an agent's sessions stopped using. It measures use by counting against the rule's name across the window, and it has no knowledge of when a grant was added. Two kinds of grant show no use as a result: one added yesterday, and one that promote (the step that adds used grants) renamed because the name was already taken. Both get listed for removal, so the README's instruction is "Read the diff."